**Q: My alerting fires twice for each failed Managed Agents workflow run, and once it choked on a null run ID. What's going on with these error events?**

Both behaviors are expected in Claude Managed Agents (beta). The `workflow_run.error` event is emitted when a workflow run meets an error, and also when an error keeps a run from being created. In the second case no run exists, so `workflow_run_id` is `null` and your handler must accept that. The duplicate alert comes from the first case: a run that ends with a `result.type` of `error` emits `workflow_run.error` and later `workflow_run.status_ended`, both carrying the same `error`. Deduplicate on `workflow_run_id`, and keep listening to `workflow_run.error`, since it is the event that reports runs that were never created.